A developer at a podcast studio wants his server bot to enter a Zoom recording session without logging in. He has the meeting number stored as text, plus the password.

In the Zoom Meeting SDK for Linux, he sets `JoinParam.userType` to `SDK_UT_WITHOUT_LOGIN` and fills the `JoinParam4WithoutLogin` struct located at `joinParam.param.withoutloginuserJoin`. Its fields are `meetingNumber`, `userName`, `psw` (the meeting password), `isVideoOff` and `isAudioOff`. Because his meeting number is a string, he converts it with `std::stoull`. The example in the Zoom plugin for Claude looks like this:

```cpp
JoinParam joinParam;
joinParam.userType = SDK_UT_WITHOUT_LOGIN;

JoinParam4WithoutLogin& params = joinParam.param.withoutloginuserJoin;
params.meetingNumber = std::stoull(meeting_number);
params.userName = "BotUser";
params.psw = meeting_password.c_str();
params.isVideoOff = false;
params.isAudioOff = false;

m_pMeetingService->Join(joinParam);
```

`params` is a reference into `joinParam`, so the values travel with it when `Join` is called on `m_pMeetingService`, the `IMeetingService`.